**The analyzer's method and deliverable**

The analyzer, a subagent spawned during hill-climbing of a Claude-powered app on an eval, starts from scores and uses them to choose which train transcripts to open. Its reading strategy is its own choice: it may sort by the target metric, diff low scorers against high scorers, correlate across metrics, or spot cases stuck flat across rounds. It hands back one proposed change with a short rationale that cites the specific traces motivating it. That rationale is saved to `vN/change.md`.